**True or false: cleaning up after a wrong MCP tunnel domain or ID**

Each statement concerns a Claude Enterprise MCP tunnel install whose domain or ID was corrected. "Wrong tunnel" means another tunnel that became involved, because the install or an added host used its ID or tokens, setup ran for it, or it lists the install's certificate authority (CA). For research preview tunnels, recognizable by a **Beta** badge, a **Beta token** or a missing **Connect tokens** section, the procedure holds only on release 3.0.0 or later.

**1. A revoked CA keeps working for a while on installs that use it.**
False. Their requests fail at once, and they keep failing until an Owner adds the CA again or the CA is replaced.

**2. Cleanup may revoke a CA on the correct tunnel.**
False. CA revocation in this procedure happens only on the wrong tunnel.

**3. The tokens to revoke on the wrong tunnel include those of added hosts.**
True. An Owner or Primary Owner works on the wrong tunnel's page and revokes the tokens that the corrected install and its added hosts used there.

**4. Every credential listed on the wrong tunnel should be revoked.**
False. A token or CA that one of that tunnel's installs still uses is kept.

**5. The CA with the corrected install's fingerprint is always revoked on the wrong tunnel.**
False. The Owner revokes it unless another install on the wrong tunnel prints the same fingerprint.

**6. With Argo CD, `setup.skip` stays `false` after the repair.**
False as a rule. The procedure begins by turning off automated sync, recording `setup.skip` and setting it to `false`. Its last step restores the recorded value and automated sync.